**`run_research_session` in the Claude Cookbook context engineering notebook**

`run_research_session` is the Python agent loop in the Claude Cookbook notebook on context engineering, published March 20, 2026. It drives a research agent on the Claude API and works with or without context management. The keyword arguments `context_management`, `betas` and `memory_handler` are optional and default to `None`, while `max_turns` defaults to 12. Baseline, compaction, tool-result clearing and memory runs all go through this one function.

```python
def run_research_session(
    initial_prompt: str,
    *,
    context_management: dict | None = None,
    betas: list[str] | None = None,
    memory_handler=None,
    max_turns: int = 12,
    label: str = "session",
    verbose: bool = True,
) -> SessionResult:
```